**`"registryType": "cargo"`**

`"registryType": "cargo"` marks a Cargo (Rust) package in the `packages` array of `server.json`, the file describing a Model Context Protocol (MCP) server to the MCP Registry. The registry is in preview, and for this type it currently supports only the official crates.io registry at `https://crates.io`.

```json
{
  "$schema": "https://static.modelcontextprotocol.io/schemas/2025-12-11/server.schema.json",
  "name": "io.github.username/widget-mcp",
  "title": "Widget",
  "description": "Rust-native MCP server",
  "version": "0.3.0",
  "packages": [
    {
      "registryType": "cargo",
      "identifier": "widget-mcp",
      "version": "0.3.0",
      "transport": { "type": "stdio" }
    }
  ]
}
```